**Q: Our lab eligibility list gets long. How does Anthropic's clinical-trial-protocol skill handle organ function, and which blood count and kidney cutoffs does it use?**

The clinical-trial-protocol skill in anthropics/healthcare treats organ function as one inclusion criterion. Claude either lists specific values or states "Adequate organ function as defined in Table X". If the requirements are complex, Claude generates a 15-parameter table titled "Laboratory Values for Inclusion".

The hematological values in that table are ANC (absolute neutrophil count) ≥1.5 × 10^9/L, platelets ≥100 × 10^9/L and hemoglobin ≥9 g/dL. The renal requirement can be met in either of two ways: creatinine clearance ≥50 mL/min by Cockcroft-Gault, or serum creatinine ≤1.5 × ULN (upper limit of normal). The skill produces preliminary protocols, which do not constitute FDA or IRB approval.